# Design note: hooks in third-party Claude Desktop deployments

Teams that depend on hooks in a third-party (3P) deployment of Claude Desktop need to account for three changes in v20.24353.0 (2027-01-05). Two alter what a `PostToolUse` hook receives, and one determines which hooks run at all.

## A hook on the Agent tool in tasks

Subagents changed in tasks, with scheduled tasks excepted. Claude began starting them only at a user's request, and they began working in the background so that Claude could reply to messages in the meantime. In those tasks, a `PostToolUse` hook on the Agent tool is handed the subagent's start rather than its report. A hook written to read the finished report will not find it there.

## A hook on Bash in Code sessions

If the user writes while a command is still running, a `PostToolUse` hook on Bash can fire before the command finishes, and it then receives no output. Setting `CLAUDE_CODE_DISABLE_BACKGROUND_TASKS` to `1` in Claude Code's managed settings prevents that. The trade-off is that commands and subagents stay in the foreground. When this would be the organization's first managed setting, follow "Add a key to Claude Code managed settings" in the docs, since a first key can turn off other policies.

## Stopping hooks from other origins

Setup gained `allowManagedHooksOnly`. With `true`, hooks from repositories, users, skills and every plugin are stopped. The organization's own plugins are not exempt, so a design that ships hooks inside an internal plugin conflicts with this value. The setting turns off `/goal` as well. It also has a limit: on a device that has Claude Code managed settings, sessions follow those settings instead.